**Why one Claude citation ends at 20 and the next begins at 20**

Two neighboring citations can share a number without overlapping. Take the plain text "The grass is green. The sky is blue." sent to the Claude API with citations enabled: one range is 0 to 20 and the following one is 20 to 36. Position 20 belongs only to the second range, since positions are 0-indexed and an end index is exclusive. The first range covers "The grass is green. " with its trailing space. These numbers are `start_char_index` and `end_char_index`, reported with `cited_text`, `document_index` and `document_title` in the plain text citation type, `char_location`.